**Q: Claude Startup Webinars listed something on agent evals for November 2026, correct?**

Yes. The series listed a webinar titled "Evals for AI Agents: How to Get the Most Out of Every New Model" for November 9, 2026. Evals are one of the subjects that Anthropic names when describing what the series covers, alongside keeping costs in check. Claude Startup Webinars are live monthly sessions for Claude Startups members, in which the Anthropic team and partners take up a topic that startups are working through. Every session in the series follows the same format, a short presentation and then live Q&A.